A developer is adding shell access to a log-analysis dashboard so Claude can search and summarize server logs. While filling in a feature comparison sheet, he reaches two columns he cannot complete: where the commands run, and the feature's data-retention eligibility.

For the Claude API bash tool, the two answers are listed together. The tool is ZDR (zero data retention) eligible, and it is a client-side tool run in the developer's environment. Claude names a command in a `tool_use` block, the dashboard executes it in its own bash session, and the output goes back to Claude in a `tool_result` block. The eligibility carries a condition: restrictions apply to Covered Models. His sheet should record the tool as eligible and note that condition, and he should check whether his chosen model is a Covered Model.